**Creating a Workspace from a Google Cloud project**

Noor runs infrastructure for a media company whose Claude access goes through Google Cloud. She is already signed in with `gcloud` and wants to add a Workspace for the video team from her terminal.

On Google Cloud (Anthropic managed), Create Workspace is called through `claude.googleapis.com`, with her project in the URL and an access token from application default credentials:

```bash
curl https://claude.googleapis.com/v1/projects/$ANTHROPIC_GOOGLE_CLOUD_PROJECT/locations/global/claudeOrganization/invoke/v1/organizations/workspaces \
    -H 'Content-Type: application/json' \
    -H 'anthropic-version: 2026-10-21' \
    -H "Authorization: Bearer $(gcloud auth application-default print-access-token)" \
    -d '{
          "name": "Workspace Name",
          "display_color": "#6C5BB9",
          "tags": {"env": "prod", "team": "platform"}
        }'
```

Noor sets `ANTHROPIC_GOOGLE_CLOUD_PROJECT` first. The URL uses the `global` location and ends in `/v1/organizations/workspaces` after `claudeOrganization/invoke`. The `Authorization` header holds the token that `gcloud auth application-default print-access-token` prints. In the JSON body, only `name` is required.